**The Amazon Bedrock login wizard in Claude Code**

The login wizard signs you in to Claude Code through Amazon Bedrock when you already have AWS credentials. Start Claude Code:

```bash
claude
```

At the login prompt, select **3rd-party platform**, then **Amazon Bedrock**. The wizard handles only the Claude Code side of the setup. The AWS-side prerequisites, such as enabling Anthropic models in the account, are yours to complete, once per account.